A chief technology officer has given engineers an AI assistant and now asks what to change next, and what her engineers' jobs might look like later.

Ramp's long-term view, as told in Anthropic's customer story on its use of Claude Code, speaks to both. Rather than only helping engineers work faster, Ramp focused on optimizing its AI tools' effectiveness through organization-wide process changes. The story says this creates a virtuous cycle in which engineers and AI systems improve together, with compounding benefits over time. Looking ahead, Ramp saw a future where engineers focus increasingly on high-level architecture, innovation and customer-centric problem solving, while AI handles more implementation details. That division of work was Ramp's forecast rather than a reported result.